**Timeline: two jobs edit the same memory**

This walkthrough follows two Python SDK processes, a nightly tidy-up job and an operator's script, that both edit `/runbook/deploy.md` in a Claude Managed Agents memory store. A memory store is a set of text files ("memories") that agents keep across sessions; it is in public beta, and the SDK adds the `agent-memory-2026-07-22` header itself.

Both processes run this cycle, where `memory_id` is the memory's `mem_...` ID, `store` is the memory store, and `extra_line` is the text to append:

```python
mem = client.beta.memory_stores.memories.retrieve(memory_id, memory_store_id=store.id)
new_text = mem.content + extra_line

client.beta.memory_stores.memories.update(
    mem.id,
    memory_store_id=store.id,
    content=new_text,
    precondition={"type": "content_sha256", "content_sha256": mem.content_sha256},
)
```

1. The nightly job retrieves the memory by ID, takes the text from `mem.content`, and holds the hash in `mem.content_sha256`.
2. The operator's script does the same and sees the identical hash.
3. The nightly job writes first. Its hash matches, so the update is accepted and the content changes.
4. The operator's script writes next, still holding the old hash. The API answers `409` with `memory_precondition_failed_error`.
5. The script retrieves the memory again, appends its line to the fresh text, and retries with the new hash. Both additions survive.

This is optimistic concurrency: the writer proceeds on what it read, and the `precondition` catches the case where someone else changed the memory in between. It keeps a read, modify and write-back cycle from clobbering a concurrent writer. `content_sha256` is the sole precondition type that `memories.update` supports.

Step 5 applies only to that error. The API's other `409`, `memory_path_conflict_error`, says that a target `path` is already occupied, and it comes from `memories.create` or from a rename through `memories.update`. The code above sends no `path`, so a hash mismatch is the conflict it has to handle.